**Short of forcing a tool call, what's the lightest fix for a Haiku model that gets through its first turn without asking the advisor anything?**

Send it a reminder from your own code. The advisor tool (beta, Messages API, header `advisor-tool-2026-03-01`) lets a fast executor model consult a stronger advisor model mid-task. For executors that consult too rarely, Anthropic describes a mid-conversation nudge, which is a prompting pattern that lives in your agent loop. If the Haiku executor's first assistant turn holds no advisor call, append a short extra user message before its second assistant turn, for example: "You have not consulted the advisor yet." Follow that with when to call it. Skip the nudge for Opus executors, and skip it if your system prompt already asks for sparing advisor use.